A consultant is scoping a project for a regional broadcaster that needs help in several places at once: live streams, an on-demand library, ad reporting and playback quality. She wants to know whether one add-on for Claude reaches all of those areas or only the player.

The Bitmovin plugin in the Claude plugin marketplace lists six included skills. `bitmovin` is the hub skill for Bitmovin video infrastructure. Two deal with encoding: `bitmovin-encoding-live` for live encodings and `bitmovin-encoding-vod` for VOD encodings. Three carry the observability name: `bitmovin-observability-ad-report` for ad operations reports, `bitmovin-observability-collector-integration` for adding the analytics collector to a player, and `bitmovin-observability-root-cause-analysis` for explaining why a video quality metric moved. She can match each part of the broadcaster's brief to one of these six names.